**When nobody is asking**

Oluwaseun supports a clinic's front-desk software and wrote a loop that asks a Model Context Protocol (MCP) server every minute whether new email has arrived. Each other server he integrates needs its own improvised version.

The difficulty comes from MCP being request-driven: a user or model asks, and a server answers. Agents increasingly need to act on things nobody asked about, such as a new email, a repository push or a production incident. Without a dedicated mechanism, a client learns of server-side changes only by polling or holding a connection open. A server also has no standard way to say what can be watched, with which parameters, and what will be delivered.

SEP-3415 (created 2026-10-05) defines the Events extension for this gap. On protocol revision `2026-07-28` and later, Oluwaseun can discover event types with `events/list` and subscribe.